Skill and plugin security scanning is a beta feature for Claude Enterprise plans that Anthropic announced in the Claude changelog on August 6, 2026. The entry is titled "Scan skills and plugins for malicious content on Enterprise plans." With the feature, an Enterprise plan can automatically check third-party skills and plugins for malicious content. The changelog lists the entry under the product Claude, the department Security and the account type Enterprise.